**Q: From memory, the advanced example in Anthropic's plugin-structure skill doesn't inline its hooks or MCP servers in `plugin.json`; it just gives file paths. Do I have that right?**

You do. The enterprise-devops sample, from the plugin-structure skill of the plugin-dev plugin in anthropics/claude-plugins-official, sets both fields to a single string that names a separate configuration file:

```json
"hooks": "./hooks/hooks.json",
"mcpServers": "./.mcp.json"
```

The hook configuration lives in `hooks/hooks.json`, and the MCP server definitions live in `.mcp.json` at the plugin root. Every component path in this Claude Code plugin manifest is relative and begins with `./`, including the entries of the `commands` and `agents` arrays, such as `"./commands/ci"` and `"./agents/orchestration"`.